Website campaign entry is the first Zoom Virtual Agent scenario in the virtual-agent skill of the Zoom plugin, a partner-built Claude plugin in anthropics/knowledge-work-plugins. The skill makes two recommendations for it. The campaign embed snippet should control initial bot routing, which lets that routing be managed without code redeploys. Behavior specific to a given page should be handled with four methods:

```
show()
hide()
open()
close()
```